One shared credential store or a separate one for every tenant or user: Claude Managed Agents (beta) allows both layouts, and you pick the one that matches your application. The store is a vault, made with the SDK method `client.beta.vaults.create(...)` and filled with `client.beta.vaults.credentials.create(...)`. A session gets the credentials when you reference the vault at creation time by putting its ID in an array, as in `vault_ids: ["vlt_..."]`. From then on Anthropic refreshes OAuth tokens before expiry and substitutes secrets at runtime.